`mcp_servers` has a single entry in the Field monitor quickstart for Claude Managed Agents, and that entry connects the agent to Notion. Three keys describe the MCP server in the `agent.md` frontmatter: `name` is `notion`, `type` is `url`, and `url` is `https://mcp.notion.com/mcp`.

```yaml
mcp_servers:
  - name: notion
    type: url
    url: https://mcp.notion.com/mcp
```